A saved approval for a skill served over the Model Context Protocol (MCP) normally attaches to the exact file URIs and digests the host observed when the user agreed. One kind of skill offers no way to make that attachment, so a host is free to refuse it and is forbidden to assume that an earlier stored approval extends to the server's current content. In SEP-2640, the MCP Skills Extension created 2026-04-23 and now Final, this is the skill whose entry has `resources` set to `"dynamic"`.